The wrong price list ended up in a garden center's spring-planning workspace on Claude Enterprise. Its developer wants that single document gone and everything else untouched. The workspace is a project in the new projects experience, where every save gives a file a new ID.

The Compliance API's Delete file endpoint removes one attachment when given the file's current ID. List project attachments supplies that ID:

```
GET /v1/compliance/apps/projects/{project_id}/attachments
```

If the garden center needs a copy, the developer exports the file before deleting, because a successful delete is permanent. After the call succeeds, the API stops returning the attachment, and the stored content is then erased. Some content can still remain: a project holds its own copy of a file attached to a message, and deleting that copy can leave the user's original upload. The delete requires a Compliance Access Key with `delete:compliance_user_data`.